**Zoom Cobrowse SDK error code ranges**

Error codes in the Zoom Cobrowse SDK, Zoom's toolkit for collaborative browsing on the web, fall into three groups according to the `zoom-cobrowse-sdk` skill. Codes 1001-1017 are session errors, code 2001 covers token errors, and code 9999 covers service errors. The skill keeps its complete error code reference in `references/error-codes.md` and is distributed with the partner-built Zoom plugin for Claude in the GitHub repository anthropics/knowledge-work-plugins.